# Choosing how to start or resume Claude Code from the terminal

The Claude Code CLI has two kinds of commands. Shell commands are typed in the terminal to start or resume Claude Code. Session commands begin with `/` and are typed inside Claude Code after it starts. The right one depends on whether the work is new and whether the conversation should stay open.

**New work, with the request still undecided.** Run `claude`. It starts interactive mode, where you type prompts and Claude responds.

**New work, with the first request already known.** Put the task in quotes. Interactive mode starts with that text as the initial prompt:

```bash
claude "fix the build error"
```

**One answer and no ongoing session.** Add `-p`. Claude Code runs a one-off query and then exits:

```bash
claude -p "explain this function"
```

**Picking up the latest conversation.** Run `claude -c`, which continues the most recent conversation in the current directory.

**Returning to a previous conversation.** Run `claude -r` to resume one.

**A new conversation when Claude Code is already running.** Type the session command `/clear`. The conversation you leave can be resumed with `/resume`.

| Need | Command | Typed in |
| - | - | - |
| Interactive mode | `claude` | Terminal |
| Interactive mode with an initial prompt | `claude "task"` | Terminal |
| One-off query, then exit | `claude -p "query"` | Terminal |
| Most recent conversation in this directory | `claude -c` | Terminal |
| A previous conversation | `claude -r` | Terminal |
| A new conversation | `/clear` | Claude Code session |

The pair most easily confused is `claude "task"` and `claude -p "query"`. Both accept quoted text, but only the `-p` form exits after the query.